**Why skills inside the plugins directory don't load during file work**

If Claude is working on files in `~/.claude/plugins` and a `.claude/skills` folder exists somewhere inside that directory, the folder is not loaded. A user who saw such skills load in earlier versions is seeing an intended change. Anthropic's changelog records it for Claude Code 2.1.321 as a change to nested skill loading.